Most pull requests that reach a code-review bot are small, so its author runs Claude Opus 5 with no up-front reasoning. For database migrations, she wants the model working at the very top of its range and wonders which setting unlocks that.

On the Claude API, that range is the effort level in `output_config.effort`. With thinking off, `high` is the ceiling on Claude Opus 5, Claude Sonnet 5.5, and Claude Haiku 5.5. Asking for `xhigh` or `max` there brings a 400 `invalid_request_error`. Those two levels require adaptive thinking on these models.

The migration reviews therefore need a different request. It can leave out `thinking` entirely or name the adaptive type:

```json
{
  "model": "claude-opus-5",
  "thinking": {"type": "adaptive"},
  "output_config": {"effort": "max"}
}
```

Small pull requests can keep `{"type": "disabled"}` at `high` effort or lower.